What was said in earlier conversations with an account shows up in Gong and call recording activities, so these rank first when Claude reads an activity history before a call, and recordings are not filtered out by activity origin. Claude also weighs risk signals such as declining usage, support tickets and churned seats; events such as funding, an executive change or a new hire; recent product signals; and open opportunities or the renewal timeline. These priorities come from call-prep in the Common Room plugin, which applies them on top of the account-research skill.